Matching an approval to the request it belongs to is the task of the day for a moving company's developer, whose agent books trucks through the company's Rust back end. Comparing the same field on every event does not work, because the field changes its name.

Claude Managed Agents (beta) refers to one tool call's ID under three names in the Rust SDK:

| Event | Field holding the call's ID |
|---|---|
| The call, such as `AgentCustomToolUse` | `id` |
| `UserToolConfirmation`, the echo of a decision | `tool_use_id` |
| `UserCustomToolResult` | `custom_tool_use_id` |

The echo also carries `result`, the decision. A `HashMap` named `approved`, filled with `approved.insert(call.id.clone(), call)`, is therefore looked up like this:

```rust
// Event is BetaManagedAgentsStreamSessionEvents,
// Decision is BetaManagedAgentsUserToolConfirmationResult
Event::UserToolConfirmation(echo) => {
    if let (Some(call), Decision::Allow) = (approved.remove(&echo.tool_use_id), echo.result) {
        run(&call.id, &call.name, &call.input).await?;
    }
}
```

`run` is your helper that executes the tool and sends `user_custom_tool_result`.